The end date of an attestation, `review_date`, is one of two endings that apply to every kind of control in claude.ai Security posture, whether automatic, manual or information-only. An attestation is a person's recorded statement of how the organization stands on a control, and it stops being in effect when that date arrives. The other ending common to all controls is a person's action: someone changes the attestation or clears it.